**`repository_limit_exceeded` and the per-list cap of 1,000**

`repository_limit_exceeded` arrives with `400` when a repository update adds to a Bundle list and that list would hold more than 1,000 distinct entries. An `owner/*` entry uses up one of the 1,000. Lists filled in claude.ai can be longer than the cap, and the Claude Tag API (beta, Claude Enterprise organizations only) still lets you read them, send them back, and remove entries. Adding an entry to such a list works only if the same request brings it down to 1,000.